**Q: Why do my Claude Code workflows all show up as `custom` in telemetry? One of them is basically a built-in script that I only tweaked.**

That tweak is enough to trigger the substitution. The OpenTelemetry event attribute `workflow.name` holds the workflow script's `meta.name` and is emitted alongside `workflow.run_id`, the identifier of a Workflow tool run. Built-in names appear verbatim when the run executes the unmodified built-in script. User-authored names, including edited copies of built-in scripts, are replaced with `custom` unless you enable tool details:

```bash
export OTEL_LOG_TOOL_DETAILS=1
```

With that variable set, the replacement no longer happens. `workflow.name` appears on events only, not on metrics.